### Why are there events dated from when the Compliance API was disabled?

*I thought "off" meant the Activity Feed records nothing at all, yet a few entries fall inside that window.*

"Nothing at all" overstates it. Most activity goes unrecorded while the Compliance API is off, but Access Transparency events are an exception. If your organization is enrolled in Access Transparency, those events are recorded even with the Compliance API turned off. For the same reason, the Activity Feed can include some that predate the first time your organization enabled the API.

The other exception is the `org_compliance_api_settings_updated` activity, which logs the disable in Claude Console. Ordinary activity from the off period wasn't recorded and can't be recovered later.